Viewing the decision letter, starting a new prior authorization review or exiting are the three choices a user gets once a review is finished. Just before them comes a short summary covering the request's ID, member, service and outcome, along with the generated files and next steps suited to the decision type. An authorization number and validity dates appear only for approvals. This final step is specified by the prior-auth-review-skill in Anthropic's anthropics/healthcare repository.